# Questions and answers: protein structures in Claude

**Do I need the Claude Science desktop app?**
No. The standalone desktop app has closed, and Claude Science is now turned on within Claude. If you worked in the app before, visit claude.ai/move-claude-science to add that work to Claude.

**Can I see a protein in 3D on the Free plan?**
Yes. On a computer, select the protein's `.pdb` or `.cif` file in your chat. Viewing it does not require adding Claude Science.

**What does require Claude Science?**
Commenting on the structure and converting it. Both need Claude Science added on a paid plan.

**Are there conditions for organizations?**
Team and Enterprise plans need **Artifacts** turned on. In some organizations, files that you attach open as text.

**Claude sent me a `.cif` file, but I need PDB. What do I do?**
With Claude Science on a paid plan, open the file, select **Download**, and then select **PDB**. The conversion applies to a protein's `.cif` file that Claude sent in your chat, and the structure can have at most 35,000 atoms.

**How do I recolor or restyle the chains?**
Open the protein in your chat and select **Properties** in the Claude Science protein viewer.

**Can I keep a particular angle and come back to it?**
Select **Scenes**, then **Save scene**. A scene is a stored view that you can return to as you explore. Scenes don't persist: they are lost once you reload the page.